To help teammates, a developer on a community-garden plot planner is writing a script that reads the error from a failed GitHub Actions login to the Claude API and names the setting at fault. Every failure he provokes gives back the same words.

The script cannot work that way. In Workload Identity Federation (WIF), where a GitHub identity token is exchanged for a short-lived Anthropic access token, a denied exchange is opaque: HTTP `401`, an `authentication_error`, and the fixed message `Authentication failed`, no matter which check rejected the token.

The response does separate success from denial, which is enough to verify a setup. A successful exchange returns an `access_token` whose value starts with `sk-ant-oat01-`, along with `expires_in`, measured in seconds. For the cause of a denial, he should open the Claude Console's authentication history page at `https://platform.claude.com/keys/workload-identity?tab=history`, where the attempt's entry shows the reason in most cases.